`Anthropic::Model::CLAUDE_OPUS_5_6` is the constant that selects Claude Opus 5.6 in the Anthropic Ruby SDK. It is passed as `model:` to `client.messages.create`, next to `max_tokens:` and `messages:`. The gem comes from RubyGems through `bundle add anthropic`, is loaded with `require "anthropic"`, and builds its client with `Anthropic::Client.new`. The returned message holds the reply in `message.content`.

```ruby
require "anthropic"

client = Anthropic::Client.new
message = client.messages.create(
  model: Anthropic::Model::CLAUDE_OPUS_5_6,
  max_tokens: 1024,
  messages: [{ role: "user", content: "Hello, Claude" }]
)
puts(message.content)
```